**Q: Hi! I teach science in Texas, and we have our own standards. Will the lesson differentiation skill in Anthropic's k12-teacher-skills repository handle that, and how does it look up my standard?**

The `k12-lesson-differentiation` skill names Texas specifically. Texas uses TEKS Science, so the skill tells Claude to pass `jurisdiction="Texas"` to the Learning Commons Knowledge Graph when the teacher's state is Texas:

```
find_standard_statement(code=<code>, academicSubject="Science", jurisdiction="Texas")
```

The general rule for science is to resolve the standard with `academicSubject="Science"` and to add `jurisdiction="<state>"` when the state is known. The lookup retrieves the verbatim text of the Performance Expectation (PE) and its `caseIdentifierUUID`. When a jurisdiction is passed and the graph returns a state-specific standard, Claude is to use that standard's code and text verbatim.